Could another person rebuild this analysis from its documentation alone? Are the limitations and assumptions written out? Does each title give the insight and the date range rather than only naming a metric? Are figures shown with suitable precision and consistent formatting, and do bar charts begin at zero, with labeled axes and matching scales from panel to panel? These questions correspond to the reproducibility, caveat transparency, title clarity, number formatting and chart accuracy items, which are the presentation checks of the `/validate-data` skill in Anthropic's knowledge-work-plugins data plugin.